**We'd like users to see our brand before anything else. With sign-in with Claude on a connector, does Claude's approval page always have to come first?**

No. After a person selects **Continue with Claude** while adding your MCP connector, you can show your own page before Claude's approval page, so people see your site first. In the flow, Claude sends its authorization request to your authorization server with `idp_hint=claude`. Your server can then display a page, such as a "Continue with Claude" page, before it sends its sign-in request to `auth.claude.com`, where the person approves.

The extra page is optional, and without it Claude's approval page is the first page a new user sees. The sign-in option is in beta and is for remote connectors with a Verified directory listing.